**Knowing when a background session is waiting for you**

With agent view open in Claude Code, a background session may pause for your input. The `Notification` hook matcher for that moment is `agent_needs_input`. The same matcher also covers two prompts in terminal sessions, each after roughly six seconds without typing: auto mode's notice about classifier request charges, and the terminal setup question for an agent team teammate. The teammate case works only on v2.1.248 or later. Set `"matcher": "agent_needs_input"` to have your notification command run for these events.